A logistics software vendor installs its freight-tracking assistant on whichever cloud each customer prefers, and wants long chats summarized without pauses. Background compaction does that. It is in beta behind the header `compact-2026-09-04` on the Claude API, Amazon Bedrock, Claude Platform on AWS, Claude Models on Google Cloud (Google managed) and Microsoft Foundry. On Amazon Bedrock's `bedrock-runtime`, it is available through the InvokeModel API, with the beta sent in the request body.

The supported models are Claude Fable 5.2, 5.1 and 5; Claude Mythos 5.2, 5.1, 5 and Mythos Preview; Claude Opus 5.6, 5.5, 5, 4.8, 4.7 and 4.6; Claude Sonnet 5.6, 5.5, 5 and 4.6; and Claude Haiku 5.5. The Claude API carries all of them. Other platforms can carry fewer: `bedrock-runtime`, for instance, lacks Claude Mythos 5 and Mythos Preview.